Preserved thinking adds a constraint to keep-tail compaction, the Claude Messages API beta that summarizes older turns and resends recent ones verbatim. The constraint applies when an application sends thinking blocks back on a model with preserved thinking. In that case, the thinking inside the kept turns is valid only for as long as the conditions for kept thinking hold. One of those conditions restricts the cut point, meaning the position in the history that separates summarized messages from kept ones.